**Q: What documents come out of the full scientific-problem-selection workflow in the Bio-Research plugin, and in what order?**

Skill 9, the meta-framework in Anthropic's knowledge-work-plugins repository, chains eight skills, and each one produces its own output. Skill 1 yields a Problem Ideation Document, Skill 2 a Risk Assessment Matrix, Skill 3 an Impact Assessment Document and Skill 4 a Parameter Strategy Document. Skill 5 then gives a Decision Tree Map and Skill 6 an Adversity Playbook. Skill 7, the Problem Inversion Analysis, is done only if needed. Skill 8 closes the sequence with an Integrated Project Plan plus Communication Materials.

The starting point is a vague idea or area of interest, and the intended end point is a comprehensive, rigorous project ready to execute.